**Plan review: a vendor's rollout of end-customer ZDR applications**

The plan under review comes from a Claude Platform vendor whose customers (end customers) will apply to Anthropic for zero data retention (ZDR).

*Plan item: "Accept the Platform Zero Data Retention terms first, and split workspaces afterward."* Reverse the order. Once accepted, the terms enable ZDR access to the models they cover in each workspace without 30-day retention, the Default Workspace included. Unapproved end customers served there would receive ZDR.

*Plan item: "One of our models has a later date from Anthropic, so separation can wait."* The later date is the separation deadline for that model alone, and accepting the terms lets you use it with ZDR sooner. This vendor also runs other models that the terms cover, so their traffic must be separated before acceptance. Accepting first is open only to vendors whose sole model has a later date.

*Plan item: "Prerequisites: none listed."* Add a Legacy ZDR arrangement for the organization that serves end customers, requested from the account team if missing. Name the admin who can accept terms in the Verification Portal.

*Plan item: "Use this path for every case."* It doesn't apply where the vendor checks and marks end customers itself. Cloud platform use, or end users who can't direct or prompt the model, call for separate guidance first. A customer who also wants Enterprise Frontier Safeguards gets ZDR here and onboards to that program separately.

*Missing item.* If link creation returns `404` with a correct user profile ID, confirm the accepted terms and the **Customer use** setting, allow a few minutes, then ask the account team.